**Decision guide: change the role or change the group?**

In Claude Enterprise, a grant (a program that Anthropic issues to an approved organization) reaches people in two links. The grant is added to a custom role, and that role is assigned to groups of members. Changing who has access means editing one of those links, and the goal decides which.

| Goal | What to change |
|---|---|
| Stop a custom role from giving access to a grant | Clear the grant's box in the Grants section of the role and save. |
| Remove one person | Take that person out of the role's groups. |
| Give access through a role that Anthropic created | Assign your groups to that role. |
| Get back under a member cap | Reduce the members in the groups of the roles that have the grant. |

**Who made the role matters.** A role that reads "Granted by Anthropic and managed centrally. These grants are read-only." was created by Anthropic, which happens for some programs. Your organization can't change its grants, so group assignment is what you control. For other programs, an Owner or Primary Owner adds the grant to a role that the organization built, and the Grants section on that role's Models tab holds the checkbox.

**Group size matters when a grant has a member cap.** Some grants have one. If a role would go past it, the role editor shows a warning that everyone in the role will lose access until the member cap is restored. The fix is made in group membership, and it covers the groups of the roles that hold that grant.